Backtesting replays historical market data through a trading model to see how the model would have performed, and the runs are memory-hungry. At the trading firm Optiver, finding waste in them used to start with an engineer's hunch. Now engineers set the goal, and Claude uses Optiver's internal profiling tools to measure, trace and fix the inefficiencies itself. In early results, backtests use 30% less memory, so more of them run on the same machines.